Bumping a pinned `anthropic` dependency from a 0.x version to v1 is not a drop-in change, because v1 of the Anthropic Python SDK has breaking changes. A maintainer planning that upgrade can find them all listed in one place: the v1 migration guide, kept in the SDK's GitHub repository, anthropics/anthropic-sdk-python, as the file MIGRATION.md on the main branch.